Limits and hedged requests are two levers against unusually slow tasks on the Claude API, and each has a price. A limit can stop long work, and a stop that fires costs an answer. A hedged request is a second attempt at a task that has reached a deadline, so it adds the cost of that attempt for every task that gets there.